The value 1000 shows up in each of the Java, PHP, Ruby and Rust quickstarts for the Claude API as the request's max-tokens setting, but how it is supplied depends on the Anthropic SDK. Where the request comes from a `MessageCreateParams` builder, the number goes into a chained method: `.max_tokens(1000)` for Rust and `.maxTokens(1000)` for Java. Where it is passed straight to the create call, it follows a colon: Ruby takes the keyword `max_tokens: 1000`, and PHP takes the named argument `maxTokens: 1000`.

```ruby
client.messages.create(
  model: Anthropic::Model::CLAUDE_OPUS_5_6,
  max_tokens: 1000,
  messages: [{role: "user", content: "What is biomass?"}]
)
```